Claude installed fine on analyst Noor's PC, yet Cowork won't start and reports "Missing HCS services: HNS, vmcompute, vfpext." She has shut the computer down and powered it on twice, with no change.

In Claude Desktop for Windows, this error means the Virtual Machine Platform service stack, which Cowork requires, isn't registered on the machine. These commands show whether the feature is enabled and its services exist:

```powershell
Get-WindowsOptionalFeature -Online -FeatureName VirtualMachinePlatform
Get-Service vmcompute, hns
```

If the feature shows as disabled or the services are missing, she re-enables it:

```powershell
Enable-WindowsOptionalFeature -Online -FeatureName VirtualMachinePlatform -All
```

Noor must then choose Restart rather than shutting down and powering on. With Windows Fast Startup enabled, a shutdown cycle can leave the virtualization services uninitialized.